**How does Claude even know it's allowed to call functions? I only passed a list of tools. And is whatever makes that work free?**

The Claude API takes care of it, and it is billed. When a request uses the `tools` parameter, the API automatically includes a special system prompt for the model that enables tool use. You don't write this prompt, but its tokens are added to the request's normal input and output tokens when the total cost is calculated. Its size depends on the model and on `tool_choice`, the setting that can require a tool call. On Claude Opus 5.6 with the default `{"type": "auto"}`, for example, the prompt is 285 tokens. Your tool definitions are counted separately from that figure.